Clients that carry their secret in the request body, for instance in a form-encoded token request, fail against a header-only credential in Claude Managed Agents (beta). The service receives the placeholder string in place of the secret and rejects it with an authentication error of its own. Environment variable credentials made in the Claude Console are header-only unless body injection was enabled in the form. The remedy is to update the vault credential so that `body` is enabled under `injection_location`:

```json
{"injection_location": {"body": true}}
```